**Environment variables for Claude Code on Agent Platform**

`CLAUDE_CODE_USE_VERTEX`, `CLOUD_ML_REGION` and `ANTHROPIC_VERTEX_PROJECT_ID` set up Claude Code for Google Cloud's Agent Platform (Google managed) without the login wizard, for example in CI or a scripted rollout. Set them in the shell where you start `claude`, replacing `YOUR-PROJECT-ID` with your Google Cloud project ID:

```bash
export CLAUDE_CODE_USE_VERTEX=1
export CLOUD_ML_REGION=global
export ANTHROPIC_VERTEX_PROJECT_ID=YOUR-PROJECT-ID
```

If `/status` then shows no API provider line, the variables aren't reaching the process.